**64 subagents at once, up from 20**

Large jobs on third-party Claude Desktop deployments could become more expensive or run into rate limits after December 17, 2026. Version 19.39161.1 let a session run 64 subagents simultaneously where 20 had been the earlier number, and the figure was 32 with 4 GB of memory or less. Administrators could cap it in Claude Code's managed settings by adding `CLAUDE_CODE_MAX_CONCURRENT_SUBAGENTS` under `env`. Two companion steps applied. A first-ever managed setting needed `parentSettingsBehavior` set to `"merge"` so that Desktop's policy stayed, and Windows machine policy needed `disableWslSessions` set to `false` if WSL sessions were in use.